The Admin permissions tab belongs to a custom role on a Claude Enterprise plan, and it is where access is set for each administrative area individually. Anthropic's changelog entry "Grant admin permissions without making someone an Owner" includes a screenshot of this tab. In that image, Billing is set to "Can view" while Analytics is set to "No access", so the one role has different access levels for the two areas.